An operations manager at a furniture retailer is comparing AI helpers for her product team. Her worry is lock-in: if the team swaps its design or analytics software next year, would the helper's workflows have to be thrown out?

The CONNECTORS.md file of the product-management plugin, in the GitHub repository anthropics/knowledge-work-plugins, calls plugins tool-agnostic. According to that file, they describe workflows in terms of categories, such as project tracker, design and product analytics, rather than in terms of specific products.

Some choices are made in advance. The `.mcp.json` file pre-configures specific MCP servers, the connectors that link the plugin to outside tools. That list is not a limit, because any MCP server in the same category works. If her team changes analytics vendors, the condition to check is that the new product has an MCP server.